# Memo to report analysts: why an old Claude project tag value is still showing

**To:** people who read usage reports broken down by project tag
**About:** project tags in Claude, which our scripts manage through the beta Admin API (beta header `ce-project-tags-2026-10-09`)

Several of you noticed usage under `Q1 pilot` after that value was retired. There are two separate causes, and only one of them clears up by itself.

**Cause one: the project still has the value.** Our organization owner archived `Q1 pilot` on the tags page in claude.ai (https://claude.ai/admin-settings/tags), which is where tag keys and the values on their lists are archived and restored. Archiving doesn't touch any project. A project that carried the value before carries it now, and the Admin API goes on returning it. The same is true when a whole tag key is archived.

Our sync script gives no signal here. When it sends a project a value that the project already has, the request always succeeds and nothing changes, archived or not. What archiving blocks is new use. An archived value can't be set on a project that doesn't already have it. An archived tag key can't give a project a new value or gain entries on its list.

**Cause two: the project was retagged, and reports haven't caught up.** A tag change can need some hours to reach reports. In that window, usage that happened after the change may be filed under the previous value, or under no value at all. Reports usually correct this within 1 or 2 days.

**How to tell them apart.** Ask an engineer to call Get Project Tags, `GET /projects/{claude_project_id}/tags`, for the project. If the old value comes back, the project needs retagging. If the new value comes back, check the report again in a day or two.